**Checklist for MCP client authors: handling embedded JSON schemas**

This checklist is for developers building a Model Context Protocol (MCP) client. It draws on SEP-1613, Ola Hungerford's Standards Track proposal created on 2025-10-06, which made JSON Schema 2020-12 the default dialect (JSON Schema version) for schemas inside MCP messages.

1. **Confirm the current rules first.** SEP-1613 has Final status and stays unchanged as a record of the accepted design. Protocol changes made after finalization appear in the current MCP specification and its changelog, which are authoritative.

2. **Find every field that holds a schema.** The proposal covers `inputSchema` and `outputSchema` in the `tools/list` response. It also covers the elicitation field `requestedSchema`, listed under the `prompts/elicit` request, and any future MCP feature that embeds JSON Schema definitions.

3. **Support 2020-12.** A client MUST support at least that dialect.

4. **Select the dialect per schema.** A client MUST validate a schema according to the dialect declared in its `$schema` field, or according to the 2020-12 default when nothing is declared.

5. **Expect several forms for tools without parameters.** SEP-1613 lists four valid `inputSchema` values for such tools. The boolean `true` is the most permissive and accepts any input, and `{}` means the same thing. `{ "type": "object" }` accepts any object whatever its properties. `{ "type": "object", "additionalProperties": false }` accepts nothing but the empty object `{}`. Note that the first of these values is a boolean and not a JSON object.